Workspace-scoped API keys do not work on Anthropic's Admin API, the organization management endpoints under `/v1/organizations/*`. The single exception is `GET /v1/organizations/me`. The restriction also runs the other way: an Admin API key (`sk-ant-admin...`) does not work on the Messages API, and neither does an OAuth token whose only scope is `org:admin`.